**Code review: a nightly job that recreates its Managed Agents agent**

*Change under review:* a Python cron job that uses the Claude Managed Agents beta in the SDK. It creates an agent, the stored configuration of model and prompt, and then opens a session on it.

```python
def nightly_job():
    agent = client.beta.agents.create(name="Nightly triage", model="claude-opus-5-6")
    client.beta.sessions.create(agent=agent.id, environment_id=ENVIRONMENT_ID)
```

**Comment 1, blocking.** The `agents.create()` call runs on every cron tick, which is a known anti-pattern. It has three costs. Each run leaves behind another orphaned agent object, each invocation pays the latency of a create call, and the versioning model is defeated because a fresh agent appears nightly instead of one agent being updated. The same objection applies at the top of a script or inside a per-request handler.

**Comment 2, the fix.** An agent is a persistent resource and not a per-run parameter. Its lifecycle is create once, run many, update in place. Please hoist the create call into one-time setup, save the resulting ID in config, an environment variable or the database, and leave only session creation in the job:

```python
def nightly_job():
    client.beta.sessions.create(agent=AGENT_ID, environment_id=ENVIRONMENT_ID)
```

**Comment 3, suggestion.** Our team edits this agent by hand, so setup code may not be needed at all. The recommended approach is to define agents and environments as version-controlled files and sync them with the CLI command `ant apply`, either manually or from CI. The SDK's `agents.create()` does the same job in code and is the right tool when provisioning has to be programmatic. For a human-maintained agent like this one, files plus `ant apply` are preferred.